Claude Code normally offers to install the Claude in Chrome extension when Claude needs a browser and the extension isn't detected, but in some organizations that prompt never shows up. Either of two organization configurations suppresses it. One is a deployed `managed-mcp.json` file that doesn't allow Claude in Chrome alongside the managed set of MCP servers. The other is a block on the `claude-in-chrome` MCP server through the `deniedMcpServers` managed setting.